Greta administers Claude Enterprise for a retail chain. Most store managers never touch the model picker and simply type into whatever opens. She has been sending reminder emails asking people to switch models before they start, and few do.

The Default model setting replaces those emails. It decides which model new conversations start on, and Greta can set it for the entire organization or for a custom role, the kind of role that defines which features a set of members can access. Store managers could start on one model and the analytics team on another.

It matters for the budget because model choice has a direct effect on spend, and the default shapes what most members run from day to day. It sets the starting point only. Which models are available at all is governed by a separate setting, Model access.